**Q: Ask Claude in our Claude for Government admin portal showed a member's email address in its answer. So Claude does see our emails?**

It doesn't. In Ask Claude, the service replaces each email address with a stand-in before Claude gets it, then shows you the real address in the answer. This applies to addresses that you type into a question as well.

The replacement covers email addresses only. Other words that you type are sent as typed, including a person's name or an address spelled out in words. If you write an address out in words, Claude receives that text unchanged.